**What must follow-up requests contain once a second model has handled a refused turn?** *My history serializer rebuilds assistant content from our own database schema, so it isn't identical to what came back.*

Change that serializer. Resumable Messages is a beta feature of the Claude API, and it lets another model take over a turn that Claude refused. After that handover, two requirements apply to later requests. Each complete content block has to be returned exactly as the API delivered it, so store the original blocks and replay those instead of a reconstruction. The requests also have to keep carrying the `resumption-2026-10-08` beta header after the handover. The rule covers complete blocks only. The other model never sees a block that was left incomplete at the refusal, and you remove that block from your display.